A TypeScript program that registers a Google Cloud Storage bucket and then attaches it to a workspace makes two kinds of Claude Platform Admin API request. The first acts on an External Storage, Anthropic's record of the bucket, and the SDK includes the Enterprise Frontier Safeguards beta header with no help. The second is a workspace request that sets `inference_data_privacy`, and there the SDK doesn't include it. Detaching works like attaching, and the Python, C#, Go, Java, PHP, Ruby and Rust SDKs behave the same. On those workspace calls, give the SDK `efs-2026-10-01`.